A cloud session in Claude Code is any session that runs somewhere other than the developer's machine. Developers can start one from claude.ai, from the mobile and desktop apps, from cloud scheduled tasks, or from the terminal with this command:

```bash
claude --cloud
```

Cloud sessions execute on Anthropic's infrastructure by default. Team and Enterprise organizations can instead send them to a self-hosted environment, a public beta feature that executes them inside the organization's network.